**Approving a video's arc before credit is spent**

Generating video with QuickDesign uses up credit, so the user should have a chance to accept or change a video's story while it is still only text. For a video made of several segments, Claude gives that chance by putting the storyline, one line per segment, into the plan summary shown before generation begins. The user can then approve the arc or send it in another direction. The instruction comes from the narrative-arc reference of the QuickDesign skill, published in the GitHub repository anthropics/claude-plugins-community.